**Q: My user typed a follow-up while an async tool call was still running, so I appended it as its own user message. Then I appended another user message with the tool's final output. The Messages API rejects this with `` `tool_result` blocks must come before other content ``. What should I change?**

Move the follow-up after the results, or drop it. The final output is a late result: it follows the call's first, running result. A `user` message with text directly before it causes the 400, because the API merges consecutive `user` messages.

To keep the follow-up, order the two messages like this:

```json
[
  {"role": "user", "content": [
    {"type": "tool_result", "tool_use_id": "call_id_here", "status": "completed", "content": "All tests passed."}
  ]},
  {"role": "user", "content": [
    {"type": "text", "text": "Can you also check the logs?"}
  ]}
]
```

The `call_id_here` value stands for the call's `id`. When the follow-up is no longer needed, removing that message also resolves the error.